How much extra waiting comes from letting one Claude model consult another during a coding task? The counts from Anthropic's internal agentic-coding benchmark were about two consultations per attempt for a Claude Opus 5 executor in August 2026, and 1.35 received out of 1.39 requested for a Claude Opus 5.5 executor. Both consulted Claude Fable 5.1. Each consultation is an additional frontier-model call on the critical path of the task. Those calls, about one or two per task, are the latency cost of an executor and advisor pairing.